A design team that wants to know which shipped screens and open pull requests have strayed from its design system can hand the check to Claude Cowork. Claude goes through the screens and pull requests, measures them against the system and marks every mismatch it finds. This Claude Cowork workflow goes by the name design system drift review, and its estimated time is roughly 15 minutes.